With a free weekend ahead, a backend developer wonders how soon an experiment in porting a library with an AI coding tool might show whether it is going anywhere. Anthropic's customer story about Wiz offers one engineer's timeline. Liron Levin tried migrating pypdf, a Python PDF library of more than 50,000 lines, to Go with Claude Code on a Saturday. Within one hour of prompting, the basic functionality was working against hundreds of test PDFs. After roughly ten hours of iterative development, the new Go library handled all 500 of his pathological test cases. When Levin had evaluated tools for this migration, Claude Code's contextual understanding was the differentiator. "Its problem-solving abilities are on another level compared to other tools," he said. That comparison is Levin's own judgment.